"How Anthropic enables self-service data analytics with Claude," written by members of Anthropic's data team in June 2026, gives a short starting list for teams beginning from zero: a handful of canonical datasets, a few dozen offline evals (simple question / answer pairs), and a thin knowledge skill. The authors say these three will capture most of the upside. Everything else they describe is what they added once those pieces were built.